For a brewery's taproom display, a developer wants one sentence of tasting notes per beer from Claude. She expects the call to hand back a plain string and isn't sure where in the response the sentence lives.

In the Anthropic Ruby SDK, `anthropic.messages.create` sends the request to the Claude API. It takes `max_tokens`, `messages` (an array of hashes with `role` and `content`) and `model`. What comes back is a message whose `content` is a list of blocks, each with a `type`. The sentence is in a text block, so she loops over the blocks and compares `type` with the symbol `:text` before reading `text`:

```ruby
anthropic = Anthropic::Client.new

message = anthropic.messages.create(
  max_tokens: 1024,
  messages: [{role: "user", content: "One sentence of tasting notes for a dry stout."}],
  model: Anthropic::Model::CLAUDE_OPUS_5_6
)

message.content.each { |block| puts block.text if block.type == :text }
```